# Exercises: predict the response to a seeded Managed Agents session

Each case below describes a request that creates a Claude Managed Agents session with `initial_events`, the array of events submitted at creation. Decide what happens, then read the answer.

**1. Three `user.message` events each carry 40 file-sourced `document` blocks.**
The response is a 400. The ceiling of 100 such blocks applies to the list in total, and this list has 120.

**2. The list holds a single `user.define_outcome` event with a `rubric`.**
The request succeeds. This is the one-call way to begin an outcome-driven session, replacing the pattern of creating the session and sending the event afterwards.

**3. The same event is sent with its `rubric` removed.**
The response is a 400, since an outcome event must have a `rubric`.

**4. Two `user.define_outcome` events are included, both with rubrics.**
This is a 400 as well. One outcome event is the maximum.

**5. The request body measures 40 MB.**
Bodies over 32 MB receive a 413.

**6. Nine events are valid and the tenth is malformed. How many are stored?**
None are stored. Validation is all-or-nothing, so the request is refused and no session exists afterwards.

**7. A content block is invalid on the send-events endpoint. Does seeding it get around the rule?**
It does not. Per-event content rules are identical in both places.

**8. A request with two valid messages returns successfully. Might the second still be awaiting validation?**
No. Before the response returns, every event has been validated and persisted in the order listed, each with an ID assigned by the server, just as if it had been posted to the send-events endpoint right after creation.